**Getting a policy that fits the organization**

Specific facts and a clear outline make an AI policy request effective. Claude Academy's sample nonprofit describes itself as having 75 staff and 200 volunteers, serving minors aged 12-18, handling sensitive health information, answering to donors who expect transparency, employing staff with widely varying AI skills and worrying about bias. It then names five sections: governance, data protection, use cases (approved, prohibited, and gray areas reviewed case by case), staff guidance and ethics. That pairing of context and outline is the model prompt in Claude's "Generate an AI policy" use case.